**A teammate on our Team plan chatted with a model that isn't in our `availableModels` list, then asked Claude to run some code and seemed to be on a different model. Is that a bug?**

That's expected. On Team plans, a conversation in the new unified Claude experience isn't checked against the allowlist until it runs in a remote Cowork session, for example to run code or work with files. If it arrives there on an unlisted model, it normally moves to a listed one without any notice. Choosing an unlisted model inside that remote session fails, normally with a message that begins `Your organization's settings don't allow this model here`.